For US$20 plus tax per seat each month, billed annually, a team gets security, compliance and admin controls, provided it takes at least 20 seats and makes an annual commitment. What the team actually uses is charged as it goes, at API rates, and is subject to usage limits. Anthropic may change the price and plans at its discretion. These terms appear on the Mercado Libre case study page for the Claude Enterprise plan.